**Q: Our team commits its project config, so I was going to check `.claude/my-plugin.local.md` into the repo too. That's the intended workflow, isn't it?**

It isn't the one that the plugin-settings skill describes. In that skill, which belongs to the plugin-dev toolkit for Claude Code plugins in anthropics/claude-plugins-official, `.claude/plugin-name.local.md` settings files are user-managed. The skill gives their lifecycle as "User-managed (not in git, should be in `.gitignore`)". To follow the pattern, leave `.claude/my-plugin.local.md` out of your commits and list it in `.gitignore`. The file still sits in the project root's `.claude/` directory, where the plugin's hooks, commands and agents read its per-project configuration and state.